Review of a resolved row 10 placeholder has three exemptions in the Compliance API's daily Security posture check. The placeholder, a stand-in for a shown attestation's missing activity, resolves after two consecutive runs without the attestation. A person looks at that unless a newer stored activity explains it, an unresolved row 10 mismatch for the control explains it, or both runs show `descriptive`. A run that shows `not_evaluated` or did not read the organization adds nothing to the count and does not restart it.